**A Helm conflict on `.spec.replicas`**

`.spec.replicas` is the field for the number of replicas, and Helm can report a conflict on it during an upgrade of self-hosted Claude Managed Agents on Kubernetes. The conflict means that something other than Helm last changed that number. Check which fields the report lists. If `.spec.replicas` is the only one in conflict, run the same command again with `--force-conflicts` added.